**Q: I hop between a dozen repos and want HubSpot available in Claude Code in all of them. Do I really have to add it twelve times?**

Once is enough if you choose user scope, which makes an MCP (Model Context Protocol) server load across the projects on your machine:

```bash
claude mcp add --transport http hubspot --scope user https://mcp.hubspot.com/anthropic
```

Claude Code saves a user-scoped server in `~/.claude.json`. The entry is private to your user account, so teammates don't receive it. Include `--scope user` explicitly, since leaving the flag off gives you local scope, which loads the server in the current project only.